**GitHub integration: plans and repository types**

Claude's GitHub integration, which lets Claude read code from a repository, is available on every plan, and that includes Free. It works with two kinds of repositories: public ones, and private ones that you grant access to. On Team and Enterprise plans there is an extra condition, because you can connect your GitHub account only while GitHub is turned on for your organization.